`client.beta.sessions.create` in the Python SDK starts a session on a self-hosted Claude Managed Agents server and can deliver the first message too:

```python
import os

from anthropic import Anthropic

client = Anthropic()

session = client.beta.sessions.create(
    agent=os.environ["AGENT_ID"],
    environment_id=os.environ["ENVIRONMENT_ID"],
    initial_events=[
        {
            "type": "user.message",
            "content": [{"type": "text", "text": "Show the size of each file here."}],
        },
    ],
)
print(session.id)
```

The printed ID begins with `sesn_`. Work begins immediately, and built-in tools like `bash` execute on a worker serving the chosen environment. The client finds the server through `ANTHROPIC_BASE_URL` and `ANTHROPIC_API_KEY`.